Claude Haiku 5.5 (`claude-haiku-5-5`) is the fastest of the current models on Claude Platform. Its intended use is high-volume, latency-sensitive tasks. Pricing is stated as a starting figure: from $0.10 per input MTok and from $0.50 per output MTok. MTok is the unit of one million tokens, and both amounts are "from" prices.